**Q: My experience with long AI chats is that early instructions get lost. After Claude diagnoses my misconception and gives me a concept map, do I need to restate everything for each new topic?**

With Claude Opus 5.5 you don't. It carries instructions through longer conversations without drifting, so what it learned while diagnosing your understanding still applies as you move to related topics. You can ask for a learning sequence that takes the concepts on the map one at a time, each with its own workbook exercise. Someone who has just grasped base rates might request a sequence covering signal detection theory, information gain and the prosecutor's fallacy. Reminders like "and remember to..." aren't needed.